Structured outputs reached Claude Haiku 4.5 according to an update Anthropic dated December 4, 2025. The update said the feature, which makes API responses match developer-specified JSON schemas or tool definitions, was supported for Haiku 4.5 on the Claude Developer Platform both natively and in Microsoft Foundry. The November 14, 2025 launch had listed Haiku 4.5 support only as coming soon.